# Keeping a deal team focused on the critical path

A closing checklist lists what must be finished before a deal can close. An item is blocking when the close depends on it, and the critical path consists of the items whose slippage would push the closing date. The closing-checklist skill in Anthropic's claude-for-legal corporate-legal plugin keeps these ideas separate, on the principle that "Not all blocking items are equal."

Its example turns on lead time. Both a consent and a good-standing certificate can block a closing. The consent takes 30 days to get and therefore sits on the critical path, while the certificate takes 2 days and does not. The blocking flag alone does not reveal that difference.

Two features help bring the distinction to the people working on the deal. The first is the dataroom-watcher agent, which integrates with the skill. It reviews the checklist each day, collects status updates from email or Slack where those are connected, and posts the "what's blocking" report to the deal team channel. That report is the skill's Mode 4, which serves as the agent's output.

The second is a dashboard for longer lists. The skill directs Claude to offer one when the checklist holds more than roughly 10 items, and also whenever the user requests it. The general rule for such offers is kept in the plugin's CLAUDE.md under `## Outputs → Dashboard offer for data-heavy outputs`, and the closing-checklist skill shapes it into three parts. One part counts items by status: done, in progress, not started and at risk. Another presents the critical path grouped by workstream. The third is a sortable grid showing each item with its owner, due date and days-to-due.